**Q: I'm creating an ElevenLabs API key for the first time so I can try the Claude voice assistant cookbook, and I don't want to guess at the permissions. Which ones does it need?**

The ElevenLabs <> Claude cookbook in Anthropic's claude-cookbooks repository lists four minimum permissions for the ElevenLabs API key:

- Text to speech
- Speech to text
- Read access on voices
- Read access on models

Make sure the key has all four when you create it at elevenlabs.io/app/developers/api-keys. Confirming that the ElevenLabs key has these permissions is also one of the cookbook's troubleshooting steps for API key issues.